**A cache miss right after a build reported in**

When cached input is lost just as a background build's outcome is delivered, inspect the preceding response. If it was empty, or your application omitted it from `messages`, the cache may be invalid starting at the previous result. If it ended at a `compaction` block, the invalid part may start at that call's most recent result before the block. Otherwise the new block is simply appended and cached content normally stays untouched. The block in question is called a late result, part of async tools on the Claude Messages API.